The Key Tables section of Anthropic's reference-doc template for analytics skills, published June 3, 2026, gives each governed table one short entry. Grain means what one row represents.

```markdown
### [table_name]
- **Grain**: [...] · **Scope/exclusions**: [...]
- **Usage**: [when to use it, when NOT to, join keys, required filters]
```

Two later sections complement these entries. Gotchas records "the wrong-answer modes a senior analyst would warn you about," and Cross-References names the neighboring domain docs that own adjacent questions.